**Q: After a dropped connection I only look at history events newer than the last one I saw, to find tool calls needing a reply. Good enough?**

No. To work out which calls a Claude Managed Agents (beta) session is still waiting on, go through the whole event history, which in C# is `(await client.Beta.Sessions.Events.List(session.ID)).Paginate()`.

One filter applies during this pass: ignore every event that has no `ProcessedAt`. A queued tool confirmation, for example, can still be dropped. Also leave those events out of your set of handled event IDs. You use that set afterwards to skip duplicates on the new stream, so only events that you have really handled belong in it.

Once the waiting calls are answered, read the new stream. Take care with custom tool calls, because one whose result failed to send also looks like it's waiting and must not be started again.